**Q: I thought MCP made up its own token scheme for servers talking to servers. Is that so?**

No, the mechanism comes from OAuth 2.0. The OAuth Client Credentials extension of the Model Context Protocol (MCP), `io.modelcontextprotocol/oauth-client-credentials`, is built on the Client Credentials Grant defined in RFC 6749, section 4.4 (https://datatracker.ietf.org/doc/html/rfc6749#section-4.4). In this flow the client authenticates with application-level credentials instead of delegated user credentials, and the authorization server issues an access token with no browser redirect. The client then sends its MCP requests with that Bearer token. This grant suits cases with no user present. When a human should explicitly authorize access, use the standard MCP authorization flow instead.